**Claude Code's default model as the default in Claude Desktop on 3P**

Claude Code's default model is also the default in Claude Desktop on third-party (3P) for the Claude API, Claude Platform on AWS, and Claude Models on Google Cloud (Anthropic managed). This applies when `inferenceModels` is unset, model discovery fills the picker, and no default model is set. The picker lists that model first. Anthropic's model catalog names it, and where the app doesn't fetch the catalog, the copy shipped with the app does. Before Claude Desktop 19.28495.1, a device managed by the Enterprise Admin Console used the first discovered model.